Can a catalog of 12,000 tools go into a single Claude API request for on-demand loading? It cannot, because a request may mark no more than 10,000 tools with `defer_loading: true`. The text that Claude searches with is bounded too: BM25 queries stop at 500 characters, while regex patterns have the tighter ceiling of 200 characters. These caps belong to the tool search tool.